# Default prompt cache lifetimes in Claude Code

Claude Code uses prompt caching so that the API can reuse the unchanged start of a request, called the prefix, instead of reprocessing it. The time to live (TTL) is the idle gap a cached prefix survives. The API offers five minutes or one hour, and the one-hour TTL charges a higher rate for cache writes.

Claude Code picks the TTL separately for each request, after sorting the request into one of two fixed buckets. The **main conversation** bucket holds your interactive turns, non-interactive `-p` runs, Agent SDK turns, and the helpers that Claude Code runs inline with them. The **everything else** bucket holds requests made outside that conversation, such as subagents, workflows, in-process teammates, forks, compaction, and session titles.

The default for each bucket depends on how usage is billed:

| Bucket | Claude subscription, within included usage | API key, cloud provider, or usage credits past the plan limit |
| - | - | - |
| Main conversation | One hour | Five minutes |
| Everything else | Five minutes (one hour for server-controlled helper requests) | Five minutes |

Only a subscription within its included usage gets the hour without configuration, and even there it covers just the main conversation plus a small set of helper requests that Anthropic controls server-side.

A subscriber can move from one column to the other. After the plan's usage limit is passed, Claude Code draws on usage credits, which are billed. It then switches the main conversation to five minutes, the TTL with the lower cache write rate. Anyone who wants the hour while on credits has to choose the TTL explicitly.